A `file_id` is the unique identifier that the Files API returns for an uploaded file, and a Messages API request can refer to it in a `document`, `image` or `container_upload` block. This works on every platform that supports the Files API: the Claude API, Claude Platform on AWS, Claude Models on Google Cloud (Anthropic managed), and Microsoft Foundry (hosted on Anthropic). The chosen model must support the given file type, and the file's content is priced as input tokens.